**Q: I'd like to help with reviews on MCP pull requests but I'm short on time. Could I have an agent read a PR and post its feedback under my account?**

Don't do that. The Model Context Protocol (MCP) AI Contribution Policy forbids AI-generated comments or replies in public issues, pull requests and discussions, and disclosing the AI use does not lift the prohibition. The project is after good, high-signal feedback, and it specifically does not want someone pointing an agent at a PR and asking it for a response. The consequence is stated plainly: drive-by AI-generated comments are deleted, and the people who posted them are banned. If you want to give feedback on an MCP pull request, write the comment yourself.